**Asking Claude for only the situating context**

To request a brief description of a chunk's place in its document and nothing more, a prompt to Claude can end with "Answer only with the succinct context and nothing else." Earlier lines state the goal of better search retrieval and separate the two inputs with tags: `<document>` wraps the original text, while `<chunk>` wraps the piece to situate. Written as a Python f-string, this is a working prompt for contextual retrieval.

```python
prompt = f"""
Write a short and succinct snippet of text to situate this chunk within the
overall source document for the purposes of improving search retrieval of the chunk.

Here is the original source document:
<document>
{source_text}
</document>

Here is the chunk we want to situate within the whole document:
<chunk>
{text_chunk}
</chunk>

Answer only with the succinct context and nothing else.
"""
```